People who want to search their customer relationship management (CRM) data, manage it and update it from inside Claude can do so if that data is kept in Attio. The Claude marketplace carries an Attio integration for this purpose. To get it, a user visits the Attio entry in the marketplace and clicks the button labeled "Add to Claude".